An astronomy-education app writes long stargazing guides on demand. Its developer is adding a filter that decides which leftover live jobs may be handed to the overnight bulk run, and she needs to know what to reject.

The app uses Resumable Messages, a Claude API beta (header `resumption-2026-10-08`) that continues a paused turn with a token. Two kinds of request can't enter a Message Batch:

- A turn that sets `fallbacks` or `speed` (`Fallbacks` and `Speed` in the C# and Go SDKs) can't move to a batch.
- A request carrying an `available_on_other_model` token doesn't belong there either. A refusal on `/v1/messages` can return that token for a retry on another model, batches don't accept it, and it must be sent to `/v1/messages`.

Passing the filter doesn't make a move safe. Any turn shifted between `/v1/messages` and a batch might fail with `resumption_token_unusable`.